Read-only tools of known connectors stopped asking for approval in Claude Desktop chats and tasks on 2026-12-24, with v20.3155.1. An administrator has two ways in managed configuration to keep the prompt. For a particular server, its `toolPolicy` can set the tools to `ask`. To have Claude ask before using these read-only tools in general, the value `false` goes on `mcpPersistentAlwaysAllowEnabled`.